The `model` passed to Claude's token counting method, `messages/count_tokens`, affects the result, because not all Claude models share a tokenizer. Claude 4.7 and later models and Claude Mythos Preview use a newer one, which yields approximately 30 percent more tokens for the same input text than earlier models do. How large the increase is depends on content and workload shape. A prompt should therefore be recounted against the model that will serve it, and counts from earlier models should not be reused.